Adaeze moves her benchmark harness for Claude Code to a new launch command and notices several changes. Her personal settings no longer apply, file tools can't reach a folder outside the task, and `bypassPermissions` is rejected. The new command is:

```bash
claude --restricted -p "query"
```

All of this is how `--restricted` behaves. The flag, which requires Claude Code v2.1.248 or later, starts a restricted mode for evaluation harnesses. In that mode, built-in file tools are confined to the working directories and some of Claude Code's own files. Only managed settings and values passed with `--settings` are loaded. Claude Code refuses the `bypassPermissions` permission mode, and it refuses new cloud sessions.

To supply the configuration her benchmark needs, Adaeze passes it explicitly:

```bash
claude --restricted --settings ./settings.json -p "query"
```